**Worked example: Microsoft Entra ID with self-hosted Claude Managed Agents**

A team wants its engineers to call a self-hosted Claude Managed Agents server with Entra ID tokens. The general procedure is the same as for any OpenID Connect (OIDC) provider. The team registers the server as an API with the identifier `api://cma-server`, has clients request tokens for it, adds an entry under `auth.issuers` in the settings file, and restarts the servers. Entra ID calls for two adjustments inside that entry.

The first concerns who counts as a resource's creator. An engineer who signs in from two client applications gets a different `sub` in each, so with the default setting the server would record her as two creators. Setting `subject_claim: oid` prevents that.

The second concerns groups. A long-serving engineer belongs to many groups, and Entra ID omits the `groups` claim from his token altogether, so he matches no `roles` entry. The team could have Entra ID emit only the groups assigned to the application. It chooses the other fix: it assigns app roles to people in Entra ID and sets `groups_claim: roles`, which makes the server read app roles in place of groups.

```yaml
auth:
  issuers:
    - name: entra
      issuer_url: <the iss claim of your tokens>
      audiences: [api://cma-server]
      subject_claim: oid
      groups_claim: roles
      roles:
        - group: cma-admins
          role: admin
        - group: cma-users
          role: user
```

Here `cma-admins` and `cma-users` are the team's app role values.

The team settles on `name: entra` before anyone starts work. Besides labeling log lines, that value becomes part of the recorded creator of each resource, so it must stay fixed after resources exist.